**Activation phase: projects and champions**

Activation is Phase 2 of a Claude for nonprofits rollout, focused on first users and early wins. In this phase admins create shared projects and upload Claude documentation. They also recruit champions, the team members who provide feedback on the pilot. The recommended number of champions is 3–5. Activation follows Foundation, the phase for technical setup and access.